**`commerce_common.testing.FakeClient`**

`commerce_common.testing.FakeClient` is a testing tool in Anthropic's commerce-agents repository for scripting the model. It lets a developer drive either of the repository's two agents, the shopping agent that a business embeds for customers or the merchant agent that staff use for the back office, with no credentials at all.

```python
from commerce_common.testing import FakeClient
```